**Q: Can my teardown job archive a customer's workspaces and delete their user profile in one run?**

Only when no bucket was attached. The Claude API refuses to delete a user profile until every workspace linked to it is archived, so the job has to archive all of them, and a single one left over blocks the delete.

For an Enterprise Frontier Safeguards (EFS) customer whose linked workspace had a bucket attached, there is also a delay. Archiving detaches the bucket, and the API refuses the delete until 3 hours have passed. Schedule the delete request as a later step.

Archiving can't be undone, so download or delete the workspace's files and message batch results before the job runs.